**After a failed link, is the customer partly linked?**

An app receives an error from `auth.claude.com` on its redirect URI, or its code exchange comes back with one. The developer may wonder whether that attempt still tied the customer's Claude organization to the user profile. It did not. For linking errors in the Claude Platform OAuth linked billing beta, nothing gets recorded between organization and profile in either case. The record that a successful link would have produced is called a connection.